**Q: I want a separate task board per session in the email-agent demo. Which field in the state template sets the scope?**

There isn't one. In the UI State and Components Specification for the email-agent demo (anthropics/claude-agent-sdk-demos), scope is not part of the template definition. A state ID, the unique identifier of a UI state instance, can include a scope suffix such as `:global` or `:session:{id}` when you need one. Actions and listeners determine that suffix at runtime. For a per-session task board, leave the template free of any scope setting, and have your action or listener add the `:session:{id}` suffix to the state ID it passes to `uiState.get` and `uiState.set`. Suffixes are optional, and a plain ID like "financial_dashboard" is valid.